**Q: Which dictionary does Anthropic's clinical trial protocol skill use for coding side effects, and at what levels?**

The skill has all adverse events coded with MedDRA, the Medical Dictionary for Regulatory Activities. The protocol must state which MedDRA version is used; the skill offers 25.1 only as an example of a version number.

Three levels of the dictionary are named. Each adverse event is assigned a Lowest Level Term (LLT) and a Preferred Term (PT), and a System Organ Class (SOC) is assigned for analysis. The coding requirement applies to all adverse events, serious or not, and sits in subsection 8.3.5, Adverse Event Reporting.